**Why reasons and examples steer Claude better than bare rules**

A prompt for current Claude models (Claude 4.6 and later, and Claude Haiku 4.5) can shape behavior by stating a rule, by explaining a rule, or by demonstrating the result. The second and third methods give Claude more to work with than the first.

Consider explanation. When a prompt says why a behavior matters, Claude learns more about the author's goals and can aim its response more precisely. It can also generalize from the stated reason. A voice application shows the contrast. This instruction is the less effective one:

```text
NEVER use ellipses
```

This one is more effective:

```text
Your response will be read aloud by a text-to-speech engine, so never use ellipses since the text-to-speech engine will not know how to pronounce them.
```

Both versions forbid the same punctuation. Only the second tells Claude where the text is going and what would go wrong there.

Demonstration is the other method. Placing sample outputs in a prompt is called few-shot or multishot prompting, and it ranks among the most reliable ways to control the format, tone, and structure of what Claude writes. A small number of carefully made examples raises both accuracy and consistency. Three to five is the count that gives the best results.

Quality matters along two lines. Examples should be relevant, meaning that they closely resemble the real use case. They should also be diverse: they include edge cases, and they differ from one another enough that Claude does not adopt a pattern that the author never intended.